**`Pending` then `DeadlineExceeded` in a Binder Gauntlet Job**

Binder Gauntlet's cluster troubleshooting table (anthropics/life-sciences) covers a Kubernetes Job whose pod sits `Pending` and then ends `DeadlineExceeded`. Likely causes are no free GPU of the selected kind, a node selector or toleration that matches no node, or a used-up namespace quota. While the pod is still `Pending`, the Events section of this output names the reason:

```
kubectl --context <ctx> -n <ns> describe pod <pod-name>
```

The fix is to correct the selector or tolerations in `TOOLS.md`, the file recording tool and cluster settings, wait for quota, or ask for fewer GPUs at once.